**Are vaults in Claude Managed Agents just for MCP logins? My agent's task also needs an environment variable.**

They cover both. Vault credentials in Managed Agents (beta, header `managed-agents-2026-04-01`) include MCP authentication and environment variables. A session receives them through `vault_ids`, an optional array on the CreateSession request:

```json
{
  "agent": "agent_abc123",
  "environment_id": "env_abc123",
  "vault_ids": ["vlt_abc123"]
}
```

Note where the field sits. It belongs to the session body, alongside the required `agent` and `environment_id`, while the list of MCP servers is declared on the agent in `mcp_servers`. Because `vault_ids` is optional, a session that needs no vault credentials can leave it out entirely.